Request-level configuration is the recommended home for Claude refusal fallback, which sends a request to another model once a safety classifier has declined it. The alternative, relying on a shared flag or a cached setting, has a weakness: the value can drift. A request can then go out with no fallback at all, and nothing raises an error to reveal it.